**Audit checklist: user profile attribution across mixed-language services on Amazon Bedrock `bedrock-runtime`**

A user profile ID ties a Claude request to an end customer, and on Amazon Bedrock it travels in the body as `user_profile_id`. Use these checks on each service that calls Claude on `bedrock-runtime`.

**1. Which SDK version is installed?** Anyone who ran the commands in the install instructions for the Bedrock SDK might have received an earlier version. Such a service must insert `user_profile_id` into the request body itself.

**2. Is the insertion done with the right option?** Expect `extra_body` in Python, `.putAdditionalBodyProperty()` in Java, `request_options: {extra_body: {...}}` in Ruby, `extraBodyParams` in PHP, `.extra_field()` in Rust, and `option.WithJSONSet()` in Go.

**3. Were other body fields altered along the way?** They shouldn't be. The URL comes from `model` and, in streaming requests, from `stream: true`, both read out of the body by the SDK.

**4. Do the TypeScript and C# services pass a complete request?** TypeScript's `body` and C#'s `MessageCreateParams.FromRawUnchecked()` swap out the whole body. Flag any call where the value holds only `user_profile_id`. All of the request's fields belong next to it, with `model` and any `stream: true` unchanged.

**5. Where were the profiles created?** Amazon Bedrock profiles normally come from an organization on the Claude API, and an organization on Claude Platform on AWS is permitted instead. In the second case, record the caveat: the enforcement fields on those profiles don't always report restrictions and bans, so code shouldn't treat them as a full account of either.